# FAQ: sources and citations for a news digest built on Claude's web search

A team builds a digest with the Claude Messages API and the web search tool. Some answers go to readers verbatim, and some are blended with the team's own articles.

**Do we have to switch citations on?**
No. Citations are always enabled for web search. They arrive in a `citations` array on Claude's `text` blocks.

**What does one citation contain?**

```json
{
  "type": "web_search_result_location",
  "url": "https://en.wikipedia.org/wiki/Claude_Shannon",
  "title": "Claude Shannon - Wikipedia",
  "encrypted_index": "Eo8BCioIAhgBIiQyYjQ0OWJmZi1lNm..",
  "cited_text": "Claude Elwood Shannon (April 30, 1916 – February 24, 2001) was an American mathematician, electrical engineer, computer scientist, cryptographer and i..."
}
```

`url` and `title` identify the source, `cited_text` gives up to 150 characters of the cited content, and `encrypted_index` is a reference for multi-turn use.

**Are those fields counted as tokens?**
`cited_text`, `title` and `url` are counted in neither input nor output token usage.

**May the verbatim answers omit the sources?**
No. API outputs displayed directly to end users must include citations to the original source.

**What about the blended pieces?**
Reprocessing outputs or combining them with your own material counts as modifying them. In that case, display citations as appropriate based on consultation with your legal team.

**Readers can ask follow-up questions. Can we resend our edited text as history?**
Keep the original for that purpose. Send the assistant's content blocks back exactly as the API returned them, with `encrypted_index` on every citation and `encrypted_content` on every search result. A request in which `encrypted_content` is missing or modified fails with a 400 validation error.